Replay Theater, a Claude Code mod in the anthropics/claude-code-playground repository, builds a step-by-step replay of the file edits made in the last turn. Edits that subagents make are included in the main turn's replay. The mod groups work by turn with `turn.start` and `turn.complete` and skips subagent turns in that grouping, while the subagents' edits still appear among the main turn's steps.